**Q: We're on Claude Enterprise and are moving to Claude Desktop on a cloud provider. Some of our people use a restricted model. Does that access just come along with us?**

Don't assume it will. Some Claude access, including verification programs and restricted models, works in two stages: it's granted to your organization through a verification program, and then it's turned on for each platform you use. A cloud provider is another platform where that access has to be switched on.

If your Claude Enterprise organization relies on a program or a restricted model today, the admin should treat it as a separate step in the migration plan and allow lead time for it, so it isn't left until the end of the move.